Less classroom disruption, because students get unstuck quickly, is one of the outcomes Anthropic's case study attributes to using Claude in a K-12 learning assistant. The others are higher student self-efficacy and confidence, responses suited to a student's age and learning needs, complete visibility of AI interactions for teachers and parents, and strict safety standards for K-12 students. All five are reported for RileyBot, the assistant built by Caterham School's subsidiary Sphinx AI.